**Apart from the token bill, is there any reason to pick the one-hour TTL in Claude prompt caching?**

Two reasons: latency and rate limits. If response speed is important and follow-up prompts might arrive more than 5 minutes later, a default 5-minute entry may have expired by then, while an entry written with `"cache_control": {"type": "ephemeral", "ttl": "1h"}` can still be hit. And because cache hits are not deducted against your rate limit, turning those late follow-ups into hits improves your rate limit utilization.

The 1-hour duration costs extra. A prompt that you send more often than every 5 minutes should stay on the 5-minute cache, which keeps refreshing at no additional charge.